A municipal parking office has a permit website with no programmatic interface, and a contractor wants `claude-opus-5-5` to renew permits on it. Her in-house browser wrapper can only load pages, take screenshots and click, so she assumes she has to build every other browser action before she can start.

She doesn't. The browser toolset in the Claude Python and TypeScript SDKs (beta) accepts a custom driver: a subclass of `BetaAbstractBrowserToolset20260801` that overrides only the members, meaning the individual browser actions, that her browser supports. Each member she skips is sent to the API as disabled. Should Claude call one regardless, the SDK answers with an error and the run carries on.

One exception applies. If she overrides `execute`, the SDK counts every member as implemented and offers Claude all members that are on by default. She would then switch off the unsupported ones with `configs`.